**Code review: a Claude API project scaffolded with Claude Code**

*Pull request summary from the author:* "I used Claude Code to build this TypeScript service against the Claude API. I picked Opus without testing the alternatives. The README setup section is below."

```bash
pip install anthropic
npm install @anthropic-ai/sdk
```

**Comment 1: remove the install line that this project doesn't use.** Both package names are right, but they belong to different languages. `anthropic`, installed with pip, is Anthropic's Python SDK. `@anthropic-ai/sdk`, used with Node and npm, is the TypeScript SDK. This service is written in TypeScript, so keep only the npm line.

**Comment 2: back the model choice with evidence.** The candidates on the Claude Platform are Fable, Opus, Sonnet and Haiku. Please run a simple evaluation on examples from this service and compare cost and latency before committing. Opus may turn out to be the right pick, but at the moment it is a guess.

**Comment 3: review the generated code yourself.** Building with the Claude API through Claude Code is a valid way to work. You still need to know what good code looks like in order to review what the agent wrote for you, so please read through the changes before requesting approval again.

**Suggested study.** Claude Platform 101, a Claude Academy course of about 1.5 hours with one quiz, teaches developers to build on the Claude Platform from the ground up. It includes a standalone lesson, "Building with Claude Code", which uses the TypeScript SDK, and it also covers choosing a model by evaluation. The course expects no earlier experience with agents or with building on LLMs.